A language-tutoring platform has an internal review screen, and its developer is adding a button that opens the text of a message that was flagged. His client code attaches one stored key to every request, and he expects the new button to go through the same path.

That one operation authenticates differently. Reading a flagged message through the Compliance API uses an access token instead of a key.

The API's two key types are the Compliance Access Key (`sk-ant-api01-...`, created in claude.ai) and the Console Admin API key (`sk-ant-admin01-...`, created in the Claude Console). Both reach the Activity Feed, but swapping one for the other is no answer here, because the flagged-message read calls for a token. He keeps the key for the feed requests and gives the button its own code path that uses an access token.